`defaultConfig:` and `configs:` are the two arguments of `BetaManagedAgentsAgentToolset20260401Params::with()` that shape the Claude Managed Agents agent toolset in the Claude PHP SDK (beta, version 1.0.0+). The first sets the toolset's default; given `BetaManagedAgentsAutoPolicy::with()` as `permissionPolicy`, it selects the auto permission policy, under which a call can pause for approval. The second is a list of per-tool settings, such as disabling `web_fetch` and `web_search`.

```php
$toolset = BetaManagedAgentsAgentToolset20260401Params::with(
    defaultConfig: BetaManagedAgentsAgentToolsetDefaultConfigParams::with(
        permissionPolicy: BetaManagedAgentsAutoPolicy::with(),
    ),
    configs: [
        BetaManagedAgentsWebFetchToolConfigParams::with(enabled: false),
        BetaManagedAgentsWebSearchToolConfigParams::with(enabled: false),
    ],
);
```